**Building an internal admin panel for Claude Managed Agents. What's the full set of actions on a vault itself, leaving aside its contents?**

There are six operations on a vault, the container for credentials that Anthropic manages on your behalf:

```
POST   /v1/vaults                      CreateVault
GET    /v1/vaults                      ListVaults
GET    /v1/vaults/{vault_id}           GetVault
POST   /v1/vaults/{vault_id}           UpdateVault
DELETE /v1/vaults/{vault_id}           DeleteVault
POST   /v1/vaults/{vault_id}/archive   ArchiveVault
```

In Python and TypeScript they are `create`, `list`, `retrieve`, `update`, `delete` and `archive` on `client.beta.vaults`. Go names them `New`, `List`, `Get`, `Update`, `Delete` and `Archive` on `client.Beta.Vaults`. Managed Agents is in beta: the SDK sets the `managed-agents-2026-04-01` beta header for you, and a panel that sends raw HTTP has to add it. The secrets inside a vault have their own endpoints under `/v1/vaults/{vault_id}/credentials`.